The smb-onboard skill, which handles onboarding for Anthropic's Small Business plugin, gives team size signals from the owner's website a limited role. Such signals include staff photos, an "our team" section, and the number of locations. The skill's website-research reference treats them as a cross-check on what the owner says in the onboarding interview and states that they are never a replacement for that answer.